A postdoc joining a neuroscience lab knows the general area she cares about but has no specific project. She has roughly a week to turn that interest into something she can show her new PI.

Phase 2 (Ideation) of the complete workflow in the scientific-problem-selection skill, from Anthropic's Bio-Research plugin, is sized at about 1 week and uses Skill 1. After establishing her context and constraints, it works through relevant intuition pumps, which are Skill 1's aids for generating ideas, and steers around common ideation traps. It generates 2-3 project ideas, runs a preliminary literature search to calibrate scope, and selects the most promising idea.

She ends the phase with three things: a 2-page Problem Ideation Document containing the core idea and initial analysis, a list of 10-15 key papers, and a preliminary assessment of novelty and feasibility.